A hobbyist runs a multiplayer game server whose plugins are written in Java, and she manages it with a small command-line tool written in Go. Over the 2024 winter holidays she wanted Claude to voice village characters and summarize server logs, without writing request code from scratch twice.

Anthropic released official Java and Go SDKs on December 17, 2024, both in alpha. They live at github.com/anthropics/anthropic-sdk-java and github.com/anthropics/anthropic-sdk-go. The two then matured on separate schedules. The Java SDK moved from alpha to beta on January 31, 2025, while the Go SDK was still alpha, so her plugin reached beta footing first. On March 31, 2025, Java had its first stable release and Go entered beta. The Go SDK's first stable release came on May 22, 2025.